**`anthropic_workspace_member`: eligible roles at a glance**

In the Anthropic Terraform provider, `anthropic_workspace_member` manages a user's membership in a workspace, and `terraform destroy` removes that user from the workspace. Whether it fits depends on the person's organization role.

- User, developer and similar roles: use the resource.
- Organization admins and billing members: don't. They hold a role in every workspace already, and the API rejects both adding them to a workspace and removing them from one.